Twelve tools in Mei's MCP server for a ticketing service each make their own web request, and when the service starts demanding a version header she faces editing all twelve. The mcp-builder skill's Node/TypeScript guide for MCP SDK v2 avoids this by putting the upstream API client at module scope, in one `apiRequest` helper that every tool calls. Node 20+ has `fetch` built in, so the helper uses it directly. Its core in the guide's complete example is:

```typescript
const response = await fetch(url, {
  headers: { Authorization: `Bearer ${API_KEY}`, Accept: "application/json" },
  // Aborts when the client cancels the call, or after 30 seconds
  signal: AbortSignal.any([signal, AbortSignal.timeout(30_000)])
});
if (!response.ok) throw new ApiError(response.status);
```

Whatever the upstream API requires, whether an API key, a `User-Agent` or a version header, is sent here, in one place. Mei adds her new header to this `headers` object once.